Every Monday, Wei retypes fresh numbers into a spreadsheet that ranks a software company against its rivals, some listed and some privately held. The comps analysis Skill in Claude for Financial Services does this kind of benchmarking. It compares a target company with selected peers using both public and private company data, and generates peer benchmarking tables with valuation multiples and operating metrics that auto-refresh with live data.

Wei gets two outputs: an Excel spreadsheet with peer financial data and valuation multiples, and a written analysis of the peer selection rationale and key insights. The suggested data sources are FactSet, CapIQ, or Daloopa for public company fundamentals, and PitchBook for private company fundamentals and M&A transactions data. Asking for a "comps analysis" of the company triggers the Skill automatically. It is in research preview for Claude for Financial Services users granted access from the waitlist.